# Which Claude Code review command fits the question?

Claude Code has several commands that examine changed code, and each looks for something different.

**"Does this change contain bugs?"** Use `/code-review`, or its aliases `/review` and `/ship:review`. With no target it reviews the current diff. You can pass a PR number, a branch, or a path, as in `/review 1234`. For a deep review that runs in the cloud, use `/code-review ultra`.

**"Is it safe from attack?"** Choose `/security-review`. It compares your current branch with origin's default branch and analyzes that diff for vulnerabilities such as injection, auth issues, and data exposure. The repository must have an `origin` remote.

**"Could it be tidier?"** The `/simplify [target]` skill looks for cleanup opportunities in the changed code and applies the fixes. Four review agents work in parallel on reuse of existing helpers, simplification, efficiency, and whether the change sits at the right level of abstraction. A path or PR reference directs it to a specific target. It does not look for correctness bugs, so it cannot stand in for `/code-review`.

**"Can Claude take this through the pull request?"** The `/ship [level] [pr] [+bot]` skill commits and pushes your work where it can. If the branch has no pull request, it opens one on GitHub, GitLab, Bitbucket, or Azure DevOps, and then it reviews the change. Afterward Claude watches the pull request in the same session and pushes fixes for review feedback and failing checks until you run `/ship stop`.

| Goal | Command |
|---|---|
| Correctness bugs | `/review` |
| Vulnerabilities | `/security-review` |
| Cleanup | `/simplify` |
| Push, review, and watch | `/ship` |